Before upgrading its wedding-planning assistant, a small team is shortlisting Claude models. One requirement is that a refused request can go to another model without the team paying to cache the conversation twice.

The feature to check is fallback credit, which is in beta behind the header `fallback-credit-2026-07-01`. It bills a retry on another model at cache read prices (these differ by model) when the retry sends the credit token from the refusal. Its supported models are:

- `claude-fable-5-2`, `claude-fable-5-1` and `claude-fable-5`
- `claude-mythos-5-2` and `claude-mythos-5-1`
- `claude-opus-5-6`, `claude-opus-5-5` and `claude-opus-5`
- `claude-sonnet-5-6` and `claude-sonnet-5-5`

Those ten make up the whole list. In Anthropic's Python example, the first request goes to `claude-opus-5-5`, and the retry that carries the token goes to `claude-opus-4-8`.